Adding your buckets and keys, then switching a workspace to Enterprise Frontier Safeguards (beta) on Claude Platform on AWS, takes eight IAM actions beyond those for storage setup. Four concern workspaces: `CreateWorkspace`, `ListWorkspaces`, `GetWorkspace` and `UpdateWorkspace`. Three concern keys: `RegisterKey`, `ListKeys` and `GetKey`. The eighth is `AssumeConsole`. These alone don't cover attaching a customer-managed key, which further requires that key's KMS permissions.